Good evals for Claude apps pass a test applied by the person who owns the app. Looking through the input examples, the owner should recognize the cases they care about. Looking through the grades, they should agree that the right thing is being measured. The exact shape of the eval, for example whether its runner is a script or a test suite, matters much less. The `claude-api` skill's `/claude-api build-eval` command builds evals on this principle.